The AI-drafted text on volcanoes reads smoothly, and Mr. Tanaka is tempted to photocopy it before first period. It contains several dates and figures that he has not checked.

Claude Academy's "AI Fluency for K-12 Educators" course is direct on this point: Discernment is not optional. Discernment is the course's term for judging what an AI model returns. Teachers should evaluate outputs when accuracy matters, and a factual science text going to students is such a case.

The course names two ways to do it. One is to flag claims to verify. Mr. Tanaka marks each date and figure in the draft and confirms them before the text reaches his class. The other is to ask for citations, so he can follow up with a request that the AI cite support for the factual statements it made.